**Q: With the Agent Proxy stopped for testing, my new runner pod shows `Init:CrashLoopBackOff`. I was looking for the proxy error message instead. Did the test fail?**

That status is what a pass looks like for a new pod, provided the session also doesn't start. When Claude Code's self-hosted Agent Proxy (public beta) is stopped, a new Kubernetes runner pod's init container fails first. Check with:

```bash
kubectl -n claude-runners get pods
```

Either `Init:Error` or `Init:CrashLoopBackOff` counts. Start the proxy again afterward. Do this stopped-proxy check last and only while no other runner uses the proxy, since an outage can interrupt running sessions, and skip it on runners that set `SELF_HOSTED_RUNNER_SKIP_AGENT_PROXY_CHECK=1`.